# DataHub Skills: An Overview of the Plugin

DataHub Skills is a plugin in the Claude marketplace, found at claude.com/marketplace/plugins/datahub-skills. Its listing calls it a "DataHub development and interaction toolkit" and names seven areas that its skills cover: connector planning, PR (pull request) review, catalog search, metadata enrichment, lineage tracing, data quality management and connection setup. Alongside the skills, the plugin includes slash commands, whose names begin with a slash, and agents.

The slash commands fall into two families. Five of them begin with `/catalog-` and concern work with the DataHub catalog. `/catalog-search` searches the catalog and answers questions about the user's data. `/catalog-enrich` adds or updates metadata, such as descriptions, tags, glossary terms and ownership. `/catalog-lineage` explores lineage, traces data dependencies and performs impact analysis. `/catalog-quality` manages data quality through assertions, incidents and subscriptions. The fifth, `/catalog-setup`, handles the connection to DataHub.

Three further commands serve people who build connectors. `/connector-planning` plans a new DataHub connector: it researches the source system, maps entities, designs the architecture and creates a planning document. `/connector-review` examines connector code for standards compliance and quality. `/load-standards` reads the golden connector standard files and confirms that all of them have been loaded.

Four agents are also included in DataHub Skills. Their names are comment-resolution-checker, connector-researcher, connector-validator and metadata-searcher.